An individual scientist who wants Claude's help selecting and refining a research problem can set it up in Claude.ai by uploading a skill. The path runs through skills in Claude, then Add, then the upload option, where a previously downloaded zip file is selected. Where neither skills nor Add appears, check that "Code execution" is on in Settings, or ask the team admin on a Team or Enterprise plan. The file to download is the scientific-problem-selection ZIP, which installs the Scientific Problem Selection skill.